**Q: Generating context for every single chunk with Claude sounds expensive. How is anyone supposed to afford that in production?**

Prompt caching is the feature that helps here. The Claude Cookbook guide "Enhancing RAG with contextual retrieval" identifies it as helpful for managing costs with Contextual Retrieval, and as what makes Contextual Embeddings (adding context to each chunk before embedding) practical for production use.

Availability depended on the platform when the guide was published on September 13, 2024. At that date, prompt caching was available on Anthropic's first-party API, and it was described as coming soon to the third-party partner environments AWS Bedrock and GCP Vertex. That statement reflects the situation on the publication date.